An in-house lawyer at an appliance maker has two competitor patent numbers but no patent research tool connected. The fto-triage skill (freedom-to-operate triage, in the ip-legal plugin of Anthropic's claude-for-legal repository) still runs, but tells Claude to include this exact statement:

> **No patent database search was run.** This triage did not hit Solve Intelligence Patents, USPTO Patents Full-Text, EPO Espacenet, Google Patents, PatSnap, or any other patent corpus. A structured search across the jurisdictions in scope is required before relying on this triage for any launch decision. The analysis below is limited to patents and applications the user has named or that come up in the conversation.

Claude then proceeds to the claim-chart first pass, comparing her product with the claims element by element. That work remains valuable as long as its scope is labeled honestly.